**Reading an on-call alert: status codes from a transparency log verifier**

A scheduled job that verifies the Access Transparency transparency log (beta) has paged you with an HTTP status. Start with the response body. All endpoints under `https://api.anthropic.com/v1/compliance/transparency_log/` report failures in the standard Compliance API JSON error envelope, including those that otherwise serve text or binary content.

*Likely to clear with time:*

* `404` from `GET /inclusion` for an event that just appeared. The proof becomes available only when a checkpoint, the signed statement published each time the log grows, covers the event's position. That normally happens very shortly after the event appears, so wait briefly and ask again.
* `429`. The Compliance API's rate limit, counted for each parent organization and shared with these endpoints, was hit. Respect `retry-after`.
* `503`. The log is unavailable for the moment. Retry with backoff.

*Needs a change to the key or the request:*

* `401`: the key is invalid, deactivated or expired.
* `403`: the key does not have the required scope.
* `400`: check `anthropic-version` (empty, or not an available version), `organization_id` (malformed, or absent with a parent-organization key) and the query string (an unknown or invalid parameter). Then check that the Compliance API is enabled. A key covering the whole parent organization also gets `400` when the API is enabled for your organization but not for the parent.

*Ambiguous:* a `404` that persists. A request with no key receives `404`, as does a key that is not a Compliance Access Key or Console Admin API key. A valid key receives it when the requested position is not available or when there is no log it can read. The response will not tell you whether the organization is outside the key's scope, does not exist, or has no log yet, because those cases are indistinguishable by design.